**Q: Does Anthropic follow any recognized framework for child safety, or is it all internal policy?**

Anthropic follows an external framework. It takes a Safety by Design approach to child safety and is a signatory to the Safety by Design principles for generative AI that were published by two organizations, Thorn and All Tech Is Human. Anyone who wants to see how that commitment is going can look at Anthropic's Transparency Hub, which is where the company reports on its progress against those principles.